A ski resort's guest assistant refreshes the snow report inside its instructions before every reply and removes the lift ticket tool once tickets sell out. It worked that way for a season, and now it is moving to Claude Haiku 5.5 on the Messages API.

Both habits conflict with how Claude Haiku 5.5 treats thinking blocks, the content blocks that hold its reasoning. A block stays valid only while everything sent before it is unchanged: the `system` prompt, the `tools`, and every earlier message. Rewriting the snow report edits `system`, and removing the ticket tool edits `tools`, so thinking blocks later in the conversation fail this prefix check.

The conversation should be append-only, with new snow figures arriving in a new message at the end. A failed prefix check might or might not result in a 400 error, so the code has to identify and handle both outcomes.